The error handler in a TypeScript help-desk product surrounds only the final read of the Claude response. Still, an unhandled rejection appears now and then while a long canned reply streams into a tool.

That tool has `eager_input_streaming: true`, so the Claude API sends unvalidated input. The TypeScript SDK materializes tool input at the `content_block_stop` event, and an unparseable-JSON error rejects whatever is being awaited at that moment. When events are iterated, that is the `for await` loop. Otherwise it is `await stream.finalMessage()`. Iteration and final read are therefore wrapped together:

```ts
try {
  for await (const event of stream) { /* update the preview */ }
  const message = await stream.finalMessage();
} catch (err) {
  if (!isJsonParseFailure(err)) throw err; // the app's own check
  // retry, with a cap
}
```

Typed API errors such as `RateLimitError` and `AuthenticationError` are rethrown. Input that parses still needs schema validation.